Should tab names come from Anthropic or from the app? A developer automating a brewery's taproom event listings with `claude-mythos-5-1` is waiting for identifiers that never arrive.

With the browser use tool (`browser_toolset_20260801`), the application invents each `tab_id`, the string by which Claude addresses a tab, and lists it in the `browser_state` block that reports open tabs. The automation library's own page identifier is fine, and so is a simple counter producing `tab-1`, `tab-2`, and onward.

The string must stay stable, be non-empty, and run to no more than 4,096 characters. Control characters, newlines included, and Unicode line or paragraph separators are not allowed. One rule concerns reuse: while an earlier result still lists a tab as open under some `tab_id`, that identifier can't be given to another tab. A counter that only increases avoids the problem.